Searching the Anthropic Java SDK for a beta constant with "editing" in its name will miss the one that switches on context editing, because that constant refers to context management. Create a client from the environment, build the beta `MessageCreateParams` (package `com.anthropic.models.beta.messages`), and send the request on the beta path of the Claude API:

```java
AnthropicClient client = AnthropicOkHttpClient.fromEnv();

BetaMessage message = client.beta().messages().create(
    MessageCreateParams.builder()
        .model(Model.CLAUDE_OPUS_5_6)
        .maxTokens(1024L)
        .addBeta(AnthropicBeta.CONTEXT_MANAGEMENT_2025_06_27)
        .addUserMessage("Hello, Claude")
        .build());
```

The header that does the work is `AnthropicBeta.CONTEXT_MANAGEMENT_2025_06_27`.